To put a custom widget on an iPhone, iPad, or Android Home Screen, a person can ask Claude to build one. Two conditions apply: the person must be on a Pro, Max, or Ultra plan, and the Claude app has to be updated first. The feature is in beta. Anthropic's announcement of these Claude-built widgets carries the title "Make your own phone widgets with Claude."